A freelance photographer spends her days on location and rarely remembers to open her banking app. She would rather be told when something needs her than go looking for it.

That is the direction Qonto said it wanted to take its AI agents, whose most complex work runs on Claude. In the Claude case study on Qonto, Sophie Cornay, Business Unit Manager of Qonto's AI Lab, described a medium-term ambition that changes who starts the conversation. "The next step is moving to proactivity," she said. "We start to pull the user when their attention is required, when there is an alert, versus having the user go into the app to perform tasks. This, we believe, at some point may disappear."

Proactivity here means the agent reaches out first. Cornay presented it as an ambition, and the disappearance of going into the app for tasks as Qonto's belief about what may happen.